**`schema_enforcement_failed`: a response to leave out of history**

`schema_enforcement_failed` is a `stop_reason` that the Claude API can set when a structured outputs response, one meant to follow a JSON schema you supplied, didn't match that schema. Such mismatches are rare, and the stop reason applies to models later than Claude 5.5. The correct reaction is to discard the response entirely. Any tool calls inside it must not be run, and the response must not be appended to the conversation history.